# Questions about worktrees in Claude Code background sessions

Claude Code usually gives a background session, started with `claude --bg` or dispatched from agent view (`claude agents`, research preview), a separate git worktree for its file edits. These answers cover the surprises.

**Where is my session's worktree?**
Attach to the session, which opens its full conversation, and look at its working directory.

**Why did an edit to my main checkout get refused?**
When Claude isolates a session, three tools (`Edit`, `Write`, and `NotebookEdit`) decline main checkout paths under the current directory. The refusal holds until Claude has moved the session into its worktree.

**I pressed `←` and the session edited my files directly. Is that a bug?**
It is expected. A session that was already open and then backgrounded with `←` or `/background` continues to edit in the place where it had been working, and Claude creates no worktree for it.

**When else is no worktree created?**
There are four more cases. The session may already sit inside a linked git worktree. The file being edited may belong to a linked git worktree, such as one the session or a subagent set up with `git worktree add`. The write may fall outside the working directory. Finally, the working directory may not be a git repository while no `WorktreeCreate` hook is configured.

**Can a project that doesn't use git get isolation?**
Yes. For a different version control system, set up a `WorktreeCreate` hook, and Claude separates edits in the same manner as for git.

**What happens if that hook fails?**
In a directory that isn't a git repository, Claude gives up isolation for that directory, and its edits go directly into the working directory.